Two things determine which models a person sees when picking one for Claude Duet: the plan that the person is on and the settings of their organization. Users on different plans, or in organizations with different settings, may therefore find different models listed. Anthropic stated this condition on December 21, 2026, when its Claude changelog announced model and effort selection for Claude Duet.